**When no one at all can link an app**

If every attempt to link a Claude Platform OAuth app for linked billing (a beta feature) ends in `access_denied`, the app's own configuration may be blocking everyone. Open its **Settings** tab and look for your organization's name followed by the word "only". An app in that state is unlinkable by anybody. Choosing **Any Claude user** and clicking **Save changes** corrects the setting responsible, which is named **Who can link**.